Consider an app that waits until a customer sends a first message, creates a user profile for them, and immediately attaches its ID to the request. That timing is too tight on one Google Cloud offering, where a fresh profile may take a minute or more to arrive. Moving profile creation into the signup flow is the recommended pattern for Claude Models on Google Cloud (Google managed).